Three configuration routes exist for Ruby code that calls Claude on Microsoft Foundry. One passes `resource:` and `api_key:` to the constructor. Another passes `resource:` with `azure_ad_token_provider:`, the choice for Microsoft Entra ID. The last uses the environment, setting `ANTHROPIC_FOUNDRY_RESOURCE` and `ANTHROPIC_FOUNDRY_API_KEY` rather than supplying arguments. All three configure the same class in the Anthropic Ruby SDK, `Anthropic::FoundryClient`, which comes with the main `anthropic` gem.